A systems administrator at a university press already grants and removes every application through one login system. He dislikes the idea of tracking, in some second place, who has linked Claude to which tool.

Enterprise-managed authorization, which Anthropic announced on June 18, 2026, folds MCP access management into the workflow that governs the rest of an admin's stack. MCP is the Model Context Protocol, the basis of the connectors that give Claude context from work tools. The workflow has three parts: provision once, scope by group, and manage revocation through the identity provider (IdP). Anthropic says that because access runs through the IdP the organization already trusts, connectors fall under the same security and access controls as everything else, rather than being a separate surface to monitor.